# Case study: two kinds of conflict in Claude Code configuration

A developer working in Claude Code notices two disagreements between her personal configuration and her team's. They resolve in different ways.

The first involves commit format. Her `~/.claude/CLAUDE.md`, the global instruction file, asks for one format, and the project's `CLAUDE.md` asks for another. Both files load at session start, and when they conflict Claude may follow either one. She removes the clash by editing her global file so that it contains only preferences that hold in every project.

The second involves the `model` key, which appears in both `~/.claude/settings.json` and the project's `.claude/settings.json`. Settings files have a defined precedence:

1. Managed settings and the `--settings` flag
2. `.claude/settings.local.json`
3. `.claude/settings.json`
4. `~/.claude/settings.json`

Since `model` holds a single value and most such keys take the highest-ranked value, the project file wins over her home file. To use her own choice in this project, she sets it in `.claude/settings.local.json`. Her `permissions.allow` entries need no such handling, because most lists merge across files.

The two cases involve different kinds of file. `CLAUDE.md` and the topic files in `.claude/rules/` are guidance that Claude Code does not enforce. Permissions and hooks in `settings.json` are enforced whether or not Claude follows them: permissions control the commands and tools available to Claude, and hooks run scripts at specific points in a session. When her team needs a behavior enforced, it uses one of those two mechanisms.